**Q: My understanding is that Claude comes with ready-made Skills for Word as well as Excel, PowerPoint and PDF, and that I can also add my own. Have I got that right?**

Yes. The CLAUDE.md of the Skills cookbook in anthropics/claude-cookbooks lists four built-in Skills:

- `xlsx` for Excel workbooks with formulas and charts
- `pptx` for PowerPoint presentations
- `pdf` for PDF documents
- `docx` for Word documents

To use one of these pre-built Agent Skills, a developer references it by its `skill_id`. For work that the built-in four do not cover, the cookbook says that developers can create their own Skills and upload them through the Skills API.